**I'm new to this. If I export from Claude Desktop and import on my new computer, will Claude still have my chats and its memory?**

With Claude Desktop on third-party (3P) 4.23118.0 or later on both devices, an export moves your chats and tasks along with their attached files and output files. It also moves memory, including project memory, and some app preferences, such as keep-awake settings and prompt suggestions. Memory has one exception: if you paused memory on the old device, the export file contains it, but the import doesn't bring it in. Not every preference travels either. Language, theme, and notifications, for example, don't move with an export.